**Sending the API call to Claude on Amazon Bedrock**

After creating a boto3 Bedrock Runtime client, choosing a model and writing a user message in Python, the remaining step is to send them to Amazon Bedrock. Pass the model's ID as `modelId`, wrap the user message in a list for `messages`, and keep what comes back in a variable. The client method that does this is `converse`, here calling Claude Haiku 4.5:

```python
import boto3

client = boto3.client("bedrock-runtime", region_name="us-west-2")
user_message = {"role": "user", "content": [{"text": "What's 1+1?"}]}

response = client.converse(
    modelId="us.anthropic.claude-haiku-4-5-20251001-v1:0",
    messages=[user_message]
)
```